Quality can differ between languages even within one model. On Global-MMLU, with adaptive thinking at the `max` effort level, Claude Haiku 5.5 scores 98.1% of its own English result in Spanish and 87.0% in Yoruba. A team shipping in both languages should therefore measure its application's output separately for each. The approach is the general one covered in the Claude Platform guide "Define success criteria and build evaluations", applied to every supported language.